**We're a whole room of people on the same wifi doing the Code with Claude building-blocks exercises, and I just got rate limited halfway through. I assume that means I have to redo the setup?**

No, redoing the setup isn't the suggested fix. For being rate limited on shared wifi, the building-blocks README in Anthropic's cwc-workshops repository advises waiting ten seconds and running the program again. If you were on step 3, for example, pause and then repeat the same command:

```bash
python 03_tool_search.py
```

Losing a little time this way is fine. Each of the six steps in the code-along stands alone, so you can skip to the next file whenever you like.